Three situations stop a Claude Enterprise invite from being created: the person was already invited and the invite is still pending, the person is already a member, or the plan has a finite seat pool with every seat taken. Code that handles failures should expect the same status for all three. For the first two, the error identifies the invite or member that already exists. The Admin API answers each of them with a 400 from `POST /v1/organizations/invites`.